# Design note: separating 401 from 403 on direct-cloud Claude for M365 deployments

When the Claude for M365 add-ins call Amazon Bedrock, Google Cloud Vertex AI or Microsoft Foundry directly, two failures look alike to users but need different fixes. A 401 concerns the credential, which is invalid or expired. A 403 Forbidden or "Access denied" concerns rights: the token is valid but lacks the needed permissions. A support process can route tickets along that line.

## 401 tickets go to identity configuration

Every direct-cloud path shares three checks. The user's Microsoft Entra ID account must belong to the assigned group. If the enterprise application requires assignment, the account must be assigned to it. The OIDC trust or the OAuth client must be configured correctly.

Foundry adds checks that depend on the credential type. An API key is regenerated in Azure Portal, Keys and Endpoint. Keyless sign-in, which uses each user's Entra ID token, needs the Azure Cognitive Services `user_impersonation` permission on the Entra app with admin consent, and `entra_scope` set to `https://cognitiveservices.azure.com/.default`.

## 403 tickets go to cloud permissions

| Path | What to confirm |
| - | - |
| Bedrock | The IAM role has `bedrock:InvokeModel` permissions. |
| Vertex AI | The user's Google account has the Vertex AI User role on the project. |
| Foundry | The resource's networking rules allow the call, and any API key in use belongs to the right resource. |
| Foundry, keyless | The user holds the Cognitive Services User role on the resource. |

Organizations that use an LLM gateway handle a 403 differently: the IT admin reviews the token's scope, including the models it is allowed to call.